# Questions and Answers: Claude's Training Data and Individual Rights

**What is Claude trained on, and why?**
Anthropic trains Claude, a large language model, on varied content such as text, images and multimedia. From that content the model learns how words and content form patterns and connect to one another.

**If my details were collected, are they connected to me?**
No. Where personal data is picked up incidentally in training data, Anthropic does not link it to a specific individual.

**Can Claude go back and consult its training data?**
It cannot. Once a model has been trained, it has no access to the original training data and does not pull from it. Models also do not store text like a database.

**What rights might I have over my personal data?**
Individuals hold certain rights under laws like the GDPR and UK GDPR. The right to object to processing is one of them. Requesting that personal data be erased or corrected is another. For fuller details, Anthropic points to its Non-User Privacy Policy.

**Which Anthropic products does this guidance address?**
Anthropic's Privacy Center guidance on rights requests about training data is for consumer products. Claude Free, Pro and Max are examples, and Claude Code is included when accounts from those plans use it. Commercial products, such as Claude for Work and the Anthropic API, are handled in a different article.